RAG for projects works with all Claude features, including web search, extended thinking, and Research. RAG, or retrieval augmented generation, is the mode that Claude enables when a project's knowledge approaches or exceeds the context window limit, and a project in that mode keeps access to those tools. It is available on the paid plans Pro, Max, Ultra, Team, and Enterprise.